**Publish app under invoiced billing**

**Publish app** is the Claude Console button that takes a Linked billing app out of testing. For an organization with invoiced billing, meaning Anthropic invoices its API usage and it buys no prepaid credits, publishing takes two clicks. Click **Publish app**, and when the dialog box opens, click **Publish app** there too. The app is then live. Linked billing is part of the Claude Platform OAuth beta.